Call recorder and data enrichment are two connector categories in the sales plugin of Anthropic's knowledge-work-plugins repository. The call recorder examples are Gong, Fireflies, Zoom and Otter.ai, and they enable transcripts and call history. The data enrichment examples are Clay, ZoomInfo, Apollo, Lusha and Crunchbase, and they supply company and contact data. Every included server, along with other options, is listed in the plugin's CONNECTORS.md file.